Eight months of daily site diaries pile up on a construction project, and a manager wants to know why the foundation ran late. Most entries concern weather, deliveries and lunch breaks. The developer of the project-tracking app has tried a keyword filter to trim the diary before sending it to Claude Sonnet 5.6, but the filter drops useful lines.

For long document tasks on the Claude API, the prompt can instead ground the response in quotes. The technique has two steps: Claude first quotes the relevant parts of the documents, then performs the task based on those quotes. Current Claude models are helped by this to concentrate on relevant content and ignore the rest of the document. Each step gets its own tag, and the instruction goes below the diary:

```text
Find quotes from the site diary that relate to the foundation delay. Place these in <quotes> tags. Then, based on these quotes, list the likely causes in <info> tags.
```